**Worked example: one-word sentiment labels with Claude Haiku 5.5 and the Message Batches API in Python**

Three customer comments need a positive, negative or neutral label. The Message Batches API handles them asynchronously, and the Anthropic Python SDK workflow has four steps: prepare, submit, poll, collect.

```python
import anthropic
import time
from anthropic.types.message_create_params import MessageCreateParamsNonStreaming
from anthropic.types.messages.batch_create_params import Request

client = anthropic.Anthropic()

items_to_classify = [
    "The product quality is excellent!",
    "Terrible customer service, never again.",
    "It's okay, nothing special.",
]

requests = [
    Request(
        custom_id=f"classify-{i}",
        params=MessageCreateParamsNonStreaming(
            model="claude-haiku-5-5",
            max_tokens=1024,
            output_config={"effort": "low"},
            messages=[{
                "role": "user",
                "content": f"Classify as positive/negative/neutral (one word): {text}"
            }]
        )
    )
    for i, text in enumerate(items_to_classify)
]

batch = client.messages.batches.create(requests=requests)

while True:
    batch = client.messages.batches.retrieve(batch.id)
    if batch.processing_status == "ended":
        break
    time.sleep(10)

results = {}
for result in client.messages.batches.results(batch.id):
    if result.result.type == "succeeded":
        msg = result.result.message
        results[result.custom_id] = next((b.text for b in msg.content if b.type == "text"), "")
```

In the preparation step, a limit of 1024 tokens looks large for a single word. Claude Haiku 5.5 (`claude-haiku-5-5`) thinks by default, and that thinking is counted against `max_tokens`, so the limit has to cover both thinking and the label. The same parameters object carries `output_config={"effort": "low"}`, which a batch request is allowed to set.

Submission is the single `create(requests=requests)` call. Polling then re-fetches the batch every ten seconds and stops at the status `"ended"`.

Collection fills a dict keyed by each request's `custom_id`, here `classify-0` through `classify-2`. For every succeeded result, the `next(...)` expression picks the first content block whose type is `text`, and yields an empty string when the message has no such block.